A controls engineer hears that the plant is adopting Claude and asks whether it will be changing machine settings on the floor. For Claude for Manufacturing, the answer is no. The plugin doesn't operate equipment. It drafts documents such as quotes and reports and ranks likely causes of problems for people to check. Equipment operation belongs to a different effort. Anthropic said on November 12, 2026 that it was developing the Model Hardware Standard for that purpose. The Model Hardware Standard is a research preview that gives programmable equipment a standard way to describe three things: its measurements, its settings and its safety limits. As of that date Anthropic described the standard as in development.